**Code review: the inbound handler of a Claude Code channel with permission relay**

The submission is a TypeScript chat bridge built as a Claude Code channel, an MCP server (here `mcp`, from `@modelcontextprotocol/sdk`) that pushes messages into a session. Channels are in research preview and need explicit enabling in Team and Enterprise organizations. The author added relay so that tool approvals can be answered from chat. The handler as submitted:

```ts
const RE = /^\s*(y|yes|n|no)\s+([a-km-z]{5})\s*$/

async function onInbound(message: PlatformMessage) {
  const m = RE.exec(message.text)
  if (m) {
    await mcp.notification({
      method: 'notifications/claude/channel/permission',
      params: { request_id: m[2], behavior: m[1].startsWith('y') ? 'allow' : 'deny' },
    })
  }
  if (!allowed.has(message.from.id)) return
  await mcp.notification({
    method: 'notifications/claude/channel',
    params: { content: message.text, meta: { chat_id: String(message.chat.id) } },
  })
}
```

**Move the sender check to the top.** `allowed` is the sender allowlist, yet a verdict goes out before it is consulted. The order should be sender gate, verdict check, and chat forwarding last.

**Add the `/i` flag.** The pattern itself is right: it accepts `y abcde`, `yes abcde`, `n abcde` and `no abcde`, and `[a-km-z]{5}` is the ID format that Claude Code generates, five lowercase letters with `l` excluded. Phone autocorrect may capitalize a reply, though, and `/i` tolerates that.

**Lowercase the captures.** Once the match ignores case, normalize the ID before sending it back.

**Return after the verdict.** Without a `return`, the same text also reaches Claude as chat.

The corrected opening:

```ts
const RE = /^\s*(y|yes|n|no)\s+([a-km-z]{5})\s*$/i

if (!allowed.has(message.from.id)) return
const m = RE.exec(message.text)
if (m) {
  await mcp.notification({
    method: 'notifications/claude/channel/permission',
    params: {
      request_id: m[2].toLowerCase(),
      behavior: m[1].toLowerCase().startsWith('y') ? 'allow' : 'deny',
    },
  })
  return
}
```